**Porting a Claude upload script from the sync client to async Python. Which form of the `file` argument should I keep so it's safe in async code?**

Pass a path. With `AsyncAnthropic`, the async client in Anthropic's Python SDK, giving the Files API upload a `pathlib.Path` (or any `PathLike`) as `file` is async-safe, and the SDK reads the file for you. Your code doesn't have to open the file or load its bytes.

If the old script builds this argument:

```python
file=("report.pdf", open("report.pdf", "rb"), "application/pdf")
```

replace it with this one in the `client.files.upload()` call:

```python
file=Path("report.pdf")
```

Import `Path` with `from pathlib import Path`. The Files API is out of beta, so `client.files` needs no beta header as long as you run SDK 0.124.0 or later.